Her chief executive has a radio interview on Thursday, and Leilani, who runs communications, knows he will skim the long background document once and remember little of it. She wants him to rehearse rather than read.

The venture capital firm Airtree tackled this with Claude Cowork, a tool that gives Claude access to local files and lets it complete tasks autonomously. Partner Jackie Vullinghs told Anthropic that Airtree's Head of Marketing and Comms took a dense media briefing document and turned it into an interactive quiz app for spokesperson interview preparation. The app pulled out key messages, insights and data points from the briefing. Its purpose was to prompt the spokesperson to think through their responses "rather than just passively read a brief." Vullinghs offered it as an example of staff picking up Cowork in ways that surprised her.